Writing test fixtures for a driver-compatibility checker, a developer needs a realistic Claude API reply in which Claude reads a web page and inspects the machine simultaneously. `web_fetch` is a server tool that the API runs, and `run_command` is a client tool that the checker runs:

```json
{
  "stop_reason": "tool_use",
  "content": [
    {"type": "text", "text": "I'll fetch the article and check your system at the same time."},
    {"type": "server_tool_use", "id": "srvtoolu_01HxbWnMRmbWyMfUtJKC45rA",
     "name": "web_fetch", "input": {"url": "https://example.com/article"}},
    {"type": "tool_use", "id": "toolu_01PjgRJLbXrXEMZwDNYLnBqk",
     "name": "run_command", "input": {"command": "uname -a"}}
  ]
}
```

The correct follow-up is a user message made only of `tool_result` blocks, one per client `tool_use` block. The `srvtoolu_` call gets none, because the API runs it after this message arrives.

```json
{
  "role": "user",
  "content": [
    {"type": "tool_result", "tool_use_id": "toolu_01PjgRJLbXrXEMZwDNYLnBqk",
     "content": "Linux demo-host 6.8.0-52-generic x86_64 GNU/Linux"}
  ]
}
```

Text added after the results causes a 400 `invalid_request_error` in this case.